**Q: I keep hearing about "plan-validate-execute" for Agent Skills but it sounds abstract. What does a complete one look like?**

The pattern has the agent write a structured plan, check it against a source of truth, and execute only afterward. Here it is applied to PDF form filling:

```markdown
## PDF form filling

1. Extract form fields: `python scripts/analyze_form.py input.pdf` → `form_fields.json`
   (lists every field name, type, and whether it's required)
2. Create `field_values.json` mapping each field name to its intended value
3. Validate: `python scripts/validate_fields.py form_fields.json field_values.json`
   (checks that every field name exists in the form, types are compatible, and
   required fields aren't missing)
4. If validation fails, revise `field_values.json` and re-validate
5. Fill the form: `python scripts/fill_form.py input.pdf field_values.json output.pdf`
```

Step 1 produces the source of truth and step 2 is the plan. Steps 3 and 4 validate it, and step 5 executes by writing `output.pdf`.